# Troubleshooting: A Call on a Ruby Message Thread Failed

**Applies to:** message threads (beta) in the Anthropic Ruby SDK, created with `client.beta.messages.thread`, which keep the conversation on the server.

**`send_message` or `stream` failed, and you don't know what to resend.** Compare the length of `thread.messages` with its length before the call. If it grew, the thread kept your message, and sending that message again would repeat it. Call `send_message` with no messages. If it did not grow, make the same call again.

```ruby
msg = {role: :user, content: "How do I get there from the airport?"}
before = thread.messages.length
begin
  reply = thread.send_message(msg)
rescue StandardError
  reply = thread.messages.length > before ? thread.send_message : thread.send_message(msg)
end
```

**The reply looks like half an answer.** A call that resumes an earlier call's reply returns only the remainder of the turn. Look in `thread.messages` for the earlier content, including any tool calls that still need answers.

**The retry cost more than expected, or a tool ran twice.** After an automatic resume fails, or after you leave its stream, the next attempt starts the call over. Output is billed again and tools can run again. The thread keeps that call's container, and also its `system_` and `tools` if the call created the thread. Pass the call's other params again, because otherwise the thread's own values are used. If the call started the container, use `thread.update` before the retry to set `container` to `nil`, or to only its `skills` if it has any.

**A file arrived empty on retry.** Files have to stay open and unchanged. With resumption on, the thread rewinds them. With resumption off, rewinding is your job, and a file that isn't rewound is sent empty. A pipe can't be rewound, so read it into a string first.